A developer at a logistics company has two wishes: to stop typing up notes after each weekly meeting, and to practice speaking Portuguese. She has already built the voice assistant in the ElevenLabs <> Claude cookbook (anthropics/claude-cookbooks), and two of its suggested follow-up projects match what she wants.

The Meeting Note-Taker idea is to record and transcribe meetings in real time, then use Claude to generate summaries, action items and key takeaways from the conversation.

The Language Learning Tutor idea covers conversation practice in any language with real-time feedback. According to the cookbook, Claude can correct pronunciation, suggest better phrasing and adapt the difficulty to the learner's skill level.

Both are listed as projects to build once a developer is comfortable with the voice assistant, so she would write them herself.